Computer use in Claude Code, the Team and Enterprise beta in which Claude clicks and types in desktop apps that a user approves, works from two places. One is the Code tab in Claude Desktop, on both Mac and Windows. The other is the terminal, meaning the command-line interface (CLI), on Mac. Anthropic listed these options in the Claude changelog on December 4, 2026.